Tom, a freelance developer, finished an email-sending MCP server and is staring at an empty file, unsure which fields a listing description needs.

The MCP Registry (currently in preview) reads a file called `server.json`. Its examples put `$schema`, `name`, `title`, `description` and `version` at the top level, followed by a `packages` array. Each array entry describes one distributed package with `registryType`, `identifier`, `version` and `transport`. Tom can start from this shape:

```json
{
  "$schema": "https://static.modelcontextprotocol.io/schemas/2025-12-11/server.schema.json",
  "name": "io.github.username/email-integration-mcp",
  "title": "Email Integration",
  "description": "Send emails and manage email accounts",
  "version": "1.0.0",
  "packages": [
    {
      "registryType": "npm",
      "identifier": "@username/email-integration-mcp",
      "version": "1.0.0",
      "transport": {
        "type": "stdio"
      }
    }
  ]
}
```

Notice that `version` appears twice: once at the top level for the server, and once inside the package entry.